A customer success manager is puzzled: a polite question about a "download link" got flagged as urgent. She assumes the AI misjudged the tone.

No AI is involved in that decision. The urgent-support action in the email-agent demo (anthropics/claude-agent-sdk-demos), a one-click TypeScript operation, classifies mail with plain code. An email counts as urgent if `from_address` includes a hard-coded VIP domain, or if the lowercased subject plus body contains a keyword as a substring:

```typescript
const vipDomains = ["@bigclient.com", "@enterprise.com", "@fortune500.com"];
const urgentKeywords = [
  "urgent", "asap", "critical", "emergency", "down",
  "not working", "broken", "immediately", "production issue",
  "security breach", "data loss"
];
const isVIP = vipDomains.some(domain => email.from_address.includes(domain));
const text = `${email.subject} ${email.body_text}`.toLowerCase();
const hasUrgentKeyword = urgentKeywords.some(keyword => text.includes(keyword));
```

"Download" contains "down", so it matched. Changing the outcome means editing these lists or the matching code in the template.